A ski resort's agent builds a weekly avalanche-briefing PDF. In a hosted trial the PDF always ended up in one known folder. Since the tools moved to the resort's own machine, nobody knows where it goes.

The two kinds of environment in Claude Managed Agents (in beta on the Claude API and Claude Platform on AWS) treat finished files differently. On Anthropic's cloud sandboxes, the session's system prompt instructs the agent to copy final deliverables into `/mnt/session/outputs`. A self-hosted environment lacks that directory, and its system prompt omits the instruction. The self-hosted worker, the process that runs the agent's tools on your host, doesn't upload deliverables either.

The briefing therefore sits wherever the agent saved it, which is typically somewhere under the worker's working directory. The developer should look there first.